**`X-Api-Key` lookups inside your own application**

`X-Api-Key` is the header in which earlier Anthropic SDK releases sent the Claude API key, so it may be named in your program's middleware, log filters, or test stubs. Each piece of code that reads it needs a change once the SDK is upgraded to API version `2026-10-21`. From that point the key leaves as `Authorization: Bearer <key>`, and that is where such code has to look. Foundry clients are the exception and send `x-api-key`.